A positive community environment depends partly on how people handle their mistakes: by taking responsibility, apologizing to whoever was affected and learning from what happened. It also comes from empathy and kindness toward others, respect for opinions, viewpoints and experiences that differ, constructive feedback that is both offered and gracefully received, and attention to what serves the whole community rather than individuals alone. These five behaviors are the positive examples named in the Code of Conduct of the GitHub repository anthropics/claude-tag-plugins.